Subtitle-checking jobs at a streaming distributor read their spending limit from a config file, where someone wrote `5.00`. The code passes that text straight through, and every capped job is refused at creation.

In a Claude Managed Agents session budget, `max_list_cost.amount` is a whole number of cents written as a string. It must be greater than zero and have no leading zeros. Decimal forms such as `"25.00"` are rejected, and so is the config's `"5.00"`. Valid values look like this:

- `"50"` is fifty cents
- `"500"` is $5
- `"2500"` is $25.00

The field is a string instead of a number so that float rounding is never applied. The fix is to store cents in the config and send:

```json
{"type": "limit", "max_list_cost": {"amount": "500", "currency": "USD"}}
```

A padded `"0500"` breaks the leading-zero rule, and `"5"` would cap the job at five cents.